**Q: I'm new to this. When the review-pr command from claude-code-action leaves feedback on a pull request, where is it supposed to put it, on the code itself or as one general comment?**

Both are used, depending on the kind of feedback. The `review-pr` command in the GitHub repository anthropics/claude-code-action ends its instructions to Claude with three lines:

```
Provide feedback using inline comments for specific issues.
Use top-level comments for general observations or praise.
Keep feedback concise.
```

A specific issue belongs in an inline comment. A general observation about the pull request, or praise for it, belongs in a top-level comment. Whichever kind Claude writes, `.claude/commands/review-pr.md` tells it to keep the feedback concise.